A developer may want the Claude API to judge a tool's JSON schema, since the Anthropic Java SDK's default local check follows similar but different rules. The choice is made per tool, at the point where the tool class is added to the beta `MessageCreateParams` builder. Supplying `JsonSchemaLocalValidation.NO` next to the class skips the local check for that tool only. In this line, `createParamsBuilder` is the beta builder and `GetWeather` defines the tool.

```java
import com.anthropic.core.JsonSchemaLocalValidation;

createParamsBuilder.addTool(GetWeather.class, JsonSchemaLocalValidation.NO);
```